A team that wants to host a proxy in front of Claude Code and route model requests to the Anthropic API, Amazon Bedrock, Claude Platform on AWS, Google Cloud or Microsoft Foundry already has one in the `claude` binary. Anthropic ships it there, and the organization hosts it. The name of this self-hosted gateway is Claude apps gateway.